Token totals jumped the week an advertising agency rewired its reporting job, and the per-workspace tab went blank. Nobody changed how they work with Claude. The agency has a Claude Enterprise organization.

The job formerly called `/v1/organizations/usage_report/messages` and `/v1/organizations/cost_report` with an Analytics API key. Those legacy endpoints aren't available to Claude Enterprise organizations, so it now uses the beta Usage and Cost Analytics API (`/v1/organizations/analytics/usage` and `/cost`). Both symptoms follow from that move.

The higher totals reflect wider coverage. The legacy messages report skips usage from some Claude products, among them Cowork, text chats in Claude, and Claude Code in the terminal, whereas the Analytics API counts it.

The blank tab arises because `workspace_id` and `api_key_id` come back as `null` for such an integration. The developer drops that tab and annotates the trend chart at the switchover date.